**Everything enabled, nothing run without consent**

Connect a Model Context Protocol (MCP) server to a Claude Managed Agents (beta) agent and add no further settings. The agent then has the server's whole set of tools enabled, yet every call needs the user's approval first. Enablement and approval are separate settings, and the approval side is controlled by `permission_policy` on the `mcp_toolset`. The default that produces this behavior is named `always_ask`; Amazon Bedrock is the exception, with a default permission policy of its own.